**Decision guide: does Aptus.AI - NextOS fit the research task?**

Aptus.AI - NextOS is a legal research plugin in the Claude marketplace. The questions below help to match it to a task.

**Which jurisdiction's legislation is involved?** According to its listing, the plugin goes in depth on Italian and EU law. For Luxembourg, the in-depth coverage concerns financial-market regulation. Legislation and regulatory sources from other jurisdictions are included as well, among them France, the UK, the US, San Marino, Hong Kong and Singapore, though the listing applies the words "in depth" only to Italy, the EU and Luxembourg's financial-market rules.

**Are court rulings needed?** Case law coverage extends to Italy and the Court of Justice of the EU. A jurisdiction's place on the legislation list therefore does not mean that its rulings are covered.

**Is the complete text wanted inside the conversation?** The plugin never returns a source's full text. An answer is a report that explains what each source provides, quotes short passages verbatim, gives the in-force status of the act and links to the full text on the Aptus.AI platform.

**Which language should the answer be in?** Reports follow the user's language, and the options are Italian, English and French.

**Must anything be changed in the Aptus.AI account?** The plugin is read-only and makes no changes to the account.

**Is a subscription in place?** An Aptus.AI account with an active subscription is a requirement.